During an audit at a hospice network, compliance officer Hannah assumes that the HIPAA configuration on the Claude Enterprise plan cuts Claude Code off from outside services. Then a developer shows her Claude running a shell command on his laptop that pushes a branch to GitHub successfully.

That result is expected. With the HIPAA configuration applied, unified or earlier, Claude Code removes its Anthropic credentials from the shell commands, hooks, and MCP servers it starts, but it doesn't remove cloud provider or GitHub credentials. A command that pushes to GitHub or calls another service still works with that developer's access.

The organization's Business Associate Agreement (BAA) with Anthropic doesn't cover the data sent there. To narrow that path, Hannah's administrators can set permission rules in managed settings, which restrict the commands Claude runs.